Olu practices at a small firm and advises several clients on regulatory questions. He wants to move between their matters during the day, and his friend Beth, who works in-house for a single company, wonders whether she needs the same thing.

In the `regulatory-legal` plugin from Anthropic's claude-for-legal repository, one skill manages matter workspaces:

```
/regulatory-legal:matter-workspace
```

Its options are new, list, switch, close and none. Olu can start a workspace with new, see his workspaces with list, move to another with switch and finish one with close.

The skill comes with a condition that answers Beth's question: it is for multi-client private practice only. Olu's firm fits that description, while Beth's single-company role does not, so she can leave this skill aside.